**Can I count `usage.iterations` entries to see how many models refused?**

*And how would I spot the case where all of them said no? Claude API, server-side fallback.*

Counting entries is unreliable, because an attempt that runs server tools produces more than one.

In the server-side fallback beta (header `server-side-fallback-2026-07-01`), a refused request moves on to a fallback model. If a fallback model answers, `content` carries one `fallback` block per model that declined. `usage.iterations` lists a `message` entry for each declining model and then a `fallback_message` entry.

When no model accepts, the iterations have the same layout, so they don't tell success from failure. Check `stop_reason`, which is `refusal` in that case. You also get one `fallback` block for each handover between models.